Lena, a site reliability engineer, expected a single command to bring up Claude Gateway on Google Cloud. Reading the steps, she wonders why Terraform has to be run twice and why the first run prints a warning.

The Claude Gateway Terraform (Cloud Run) example in the anthropics/claude-code repository deploys in two passes because Terraform creates the Artifact Registry repo but does not build or push the container image. The first pass creates only the repo, the user builds and pushes the image, and the second pass applies everything:

```bash
terraform init

# 1. Create just the Artifact Registry repo:
terraform apply -target=google_artifact_registry_repository.repo

# 2. Build and push the image

# 3. Full apply:
terraform apply
```

The warning about `-target` on the first pass is expected, so Lena carries on, pushes the image, and finishes with the full `terraform apply`.